**Where in the Claude Console do I route Transcripts and Safety Cases to our bucket?**

*New to Enterprise Frontier Safeguards on Claude Platform. Also, may I pick a second bucket for these, apart from the one holding Sealed Safety Data?*

Open the workspace's Data retention page at `https://platform.claude.com/data-controls/retention`. Provided that your bucket can receive Transcripts and Safety Cases and the page shows **Safety Case and Transcript storage**, choose your bucket there, and choose that same bucket under **Sealed Safety Data storage**.

Avoid the second-bucket idea. With customer-owned storage for Enterprise Frontier Safeguards (EFS, in beta) on Claude Platform, a bucket that differs between the two settings might not get any Transcripts or Safety Cases. The save can still go through in that situation, so a successful save isn't proof that the files will arrive.